Felix writes scripts for a corporate communications team whose decks follow a fixed order and a house colour. His one-line request for "a results presentation" conveys neither.

The Claude Cookbook notebook "Claude Skills for financial applications" (October 15, 2025) prompts Claude's PowerPoint Skill (`pptx`, beta Skills API, model `claude-sonnet-5-5`) slide by slide. The prompt states the slide count, then each slide's title, layout, chart type with data values and bullet text, and it ends with design instructions. An excerpt:

```text
Create a 4-slide executive presentation for Q4 2024 financial results:
Slide 2 - Financial Highlights:
- Title: "Q4 2024 Performance Highlights"
- Create a two-column layout:
Right side - Column chart showing quarterly revenue:
Q1 2024: $12.5M
Q2 2024: $13.2M
Slide 3 - Profitability Trends:
- Add a line chart showing net margin % by quarter:
Q1 2024: 11.4%
Use professional corporate design:
- Dark blue (#003366) for headers
- Clean, modern layout
```

Felix fills in every slide this way and substitutes his team's colour code.